**Our traces show the top-level agent doing nothing for minutes after it hands off a job. Can that dead time be cut?**

*It's a coding agent on Claude Fable 5.1. The main agent delegates to helper agents, and our harness pauses it until each one finishes.*

That pause is the thing to remove. When Claude Fable 5.1 acts as the lead agent and delegates to subagents (your helper agents), the harness shouldn't force it to stop and wait for each one. On coding tasks, letting the lead carry on while subagents run lowers the average time to completion. Expect some idle stretches to remain, because the model still often waits even when it is free to continue.